A `results.jsonl` row in the `/claude-api build-eval` workflow is one JSON object describing one case from an eval of a Claude-powered app. It holds `prompt_id`, `prompt` (the full text), an ordered `tags` list, `stop_reason`, `status`, `grade` and `model`. It also carries the side-channel metrics the developer chose, meaning per-case measurements outside the grade, such as `latency_s` or `tool_calls`. The eval report reads these rows to show per-case scores, performance columns and tags.